**"Loud-minority comments" versus "broad signal"**

The phrase "separate loud-minority comments from broad signal" is the weighting instruction in the recommended Claude Cowork prompt for engagement surveys. It tells Claude to weight each theme by how many distinct respondents raised it. How forcefully a few people wrote about a topic does not set its weight. Including the phrase applies a simple practice: say in the prompt how the responses should be weighted.